Granting the real path, and not a link to it, is the way to give sandboxed Bash commands write access in Claude Code when a symlink is involved. Since release 2.1.323, if the grant goes through a symlink inside a writable folder, and that link points somewhere else or at a path that is missing, it is disregarded. The rule belongs to the Bash sandbox and applies on three platforms: macOS, Linux and WSL.